**`sandbox.allowAppleEvents` in Claude Code**

`sandbox.allowAppleEvents` is a Boolean Claude Code setting with user or managed scope and a default of `false`. It lets sandboxed commands on macOS send Apple Events, which `open`, `osascript`, and tools that open URLs in a browser need. Without it, they fail with error `-600`. With it on, sandboxed commands can launch other applications unsandboxed with no user prompt. They can also send AppleScript commands to running applications such as Terminal, subject to the per-app macOS automation-consent prompt (TCC).

```json
{
  "sandbox": {
    "enabled": true,
    "allowAppleEvents": true
  }
}
```